**Casing patterns for MCP settings in four SDKs**

Casing depends on the SDK language when configuring Model Context Protocol (MCP) servers for Claude Managed Agents (beta). Java and PHP start names in lowercase, which yields `mcpServers`, `mcpServerName`, `defaultConfig` (with `defaultConfig.enabled`), and `permissionPolicy`. C# and Go start with a capital and share `Tools`, `Type`, `Name`, `DefaultConfig`, `Configs`, `Enabled`, and `PermissionPolicy`. Acronyms separate those two: Go writes `MCPServers`, `MCPServerName`, and `URL`, whereas C# writes `McpServers`, `McpServerName`, and `Url`.